# Design note: what removes transcripts when sessions live in Postgres

**Context.** An application built on the Claude Agent SDK for Python passes `PostgresSessionStore` as its `session_store`. This is the SDK's reference Postgres adapter for the `SessionStore` protocol, example code that is neither packaged nor maintained for production. It writes transcript entries to the table `claude_session_store`. Three separate mechanisms can remove transcript data, and each covers a different case.

**1. Expiry by age belongs to the operator.** The adapter never deletes rows on its own. To expire transcripts according to whatever compliance requirements apply to you, schedule this statement:

```sql
DELETE FROM claude_session_store WHERE mtime < $cutoff
```

Partitioning the table by `mtime` is the alternative. The `mtime` column is a `bigint` holding epoch milliseconds, so `$cutoff` uses the same unit.

**2. Removing a session is an explicit call.** The adapter implements `delete()`, and the deletion cascades to subpath rows, meaning the rows stored under the same session with a non-empty `subpath` (the main transcript uses `''`). Nothing triggers it automatically. It runs only when your code invokes `delete_session_via_store()` from the SDK.

**3. Local files have their own sweep.** Transcripts on local disk under `CLAUDE_CONFIG_DIR` are swept by the CLI's `cleanupPeriodDays` setting. That sweep works independently of the database and does not expire rows in `claude_session_store`.

**Decision.** Use a scheduled `DELETE` or `mtime` partitioning for age-based expiry in Postgres, call `delete_session_via_store()` for a targeted removal, and treat `cleanupPeriodDays` as the control for local-disk transcripts only.